Elena's publishing company is replacing its internal certificate authority, and editors use Claude with in-house tools all day. She wants to swap it without an outage.

In MCP Tunnels (private beta), a tunnel holds at most two active CA certificates at a time, which allows rotation without downtime. She registers the new CA through the Tunnels API, sending the PEM text as `ca_certificate_pem`:

```shell
curl -X POST "https://api.anthropic.com/v1/tunnels/${TUNNEL_ID}/certificates" \
  -H "Authorization: Bearer $API_TOKEN" \
  -H "anthropic-version: 2023-06-01" \
  -H "anthropic-beta: mcp-tunnels-2026-02-24" \
  -H "Content-Type: application/json" \
  -d "{\"ca_certificate_pem\": $(jq -Rs . < ca.crt)}"
```

A `GET` on the same path lists the tunnel's CA certificates. Once the gateway presents a server certificate signed by the new CA, she revokes the old CA with `POST /v1/tunnels/{id}/certificates/{cert_id}/revoke`, sending the same authorization, version and beta headers.